**Zoom Apps SDK and Meeting SDK compared**

Anthropic's knowledge-work-plugins GitHub repository holds a partner-built Zoom plugin, a Claude plugin for planning, building and debugging Zoom integrations. Its Zoom Apps SDK skill, `zoom-apps-sdk`, includes a concept page titled "Zoom Apps vs Meeting SDK (Common Confusion)". That page reports a pattern seen in forums: developers try to use Meeting SDK concepts inside Zoom Apps, or Zoom Apps concepts in Meeting SDK work. The skill separates the two by asking which product contains the other.

**Zoom Apps (the Apps SDK).** The skill names this as the choice for a web app that runs inside the Zoom client. It lists five things under that heading:

- in-meeting panel
- main client
- webinar contexts
- Layers API (immersive / camera mode)
- collaborate mode (shared state)

Such an app runs in Zoom's embedded browser, and it interacts with the meeting through `@zoom/appssdk` capabilities.

**Meeting SDK.** Here the arrangement is reversed. The skill recommends the Meeting SDK when a developer wants to embed the Zoom meeting experience in their own app, outside the Zoom client. The developer's website or desktop app hosts the meeting UI, and the developer handles signature generation server-side.

**The difference in hosting.** With the Apps SDK, the Zoom client is the host and the developer's web app appears within it. With the Meeting SDK, the developer's product is the host and the Zoom meeting UI appears within that product. In the skill's description, `@zoom/appssdk` capabilities belong to the first arrangement and server-side signature generation belongs to the second.